Buying a dedicated US or Canada number on demand, exchanging messages from it and placing voice calls are all things an AI agent can do as tool calls, with the full context of the conversation available throughout. A user in Claude can do the same, including receiving messages and replying to them. The Claude marketplace connector that provides these actions is AgentPhone.